The Admin API for project tags lets an organization's own systems read and set labels on claude.ai projects. A project tag pairs a tag key, which is the category being reported on, with a value: for example, the key `cost_code` set to `CC-4410`. Reports then group Claude Enterprise usage and cost by those values. This part of the Admin API is in beta, under the beta header `ce-project-tags-2026-10-09`, and it is offered to eligible Claude Enterprise organizations rather than to every organization.